**Q: A friend on Claude Team has spreadsheet and whiteboard templates. My company is on Enterprise and I see neither. What are they, and why are they missing?**

Those are the Sheets and Whiteboards artifact templates, both in beta. Sheets gives you a spreadsheet that Claude builds with you, with formulas across tabs, where you and Claude edit the same cells. Whiteboards is a shared board for working through ideas with Claude and your team.

Both are offered on Pro, Max, Ultra, Team, and Enterprise plans, though not on Free. The difference you noticed matches the defaults: Team plans have them on from the start, while Enterprise plans keep them off until an owner turns them on. Ask an owner at your company to enable them.